Installing the Parallel CLI, upgrading an existing copy, authenticating and looking up the account balance all fall to one skill. In the Parallel plugin from the Claude marketplace, that skill is named `parallel-cli-setup`, and its whole description reads: "Install or upgrade the Parallel CLI, authenticate, and check the account balance."